**Off-by-one trouble with Claude citation locations**

*I treat every citation location as zero-based, and my PDF links are a page off. Bug?*

The bug is in that assumption. In the Claude API citations feature, the location format follows the type of document being cited:

- **PDF:** a page number range, 1-indexed.
- **Plain text:** a character index range, 0-indexed.
- **Custom content:** a content block index range, 0-indexed, referring to the original content list you provided.

PDF pages count from 1, so the first page is page 1, while the first character or first content block is index 0. In all three formats, the end of the range is exclusive.